Claude Fable 5 reads dense technical images, web applications, and detailed screenshots with substantially higher accuracy than Claude Opus 4.8, and it often spends fewer output tokens doing so. Its vision training also covers poor-quality inputs: the model is trained to use bash and crop tools when an image is flipped, blurry, or noisy.